**Helping an agent decide well in context**

Better context-dependent decisions come from an agent that knows what an instruction is for. A skill author working with Agent Skills can use this wherever instructions are flexible, that is, where the agent has freedom to choose among valid approaches. In those places a rigid directive can be less effective than a statement of purpose, so the suggested technique is to explain why the instruction exists.